Keeping track of contract renewals involves four jobs: recording a renewal found during review, showing what is due soon, filling an empty register from existing systems, and owning up to deadlines that slipped. In Anthropic's claude-for-legal repository, each job is a numbered mode of one skill. Ingesting a handoff from review is Mode 1, the upcoming-deadlines report is Mode 2, the scan of the contract management system (CLM) or e-signature tool is Mode 3, and the missed-windows report is Mode 4. That skill is renewal-tracker, in the commercial-legal plugin.